**Decision Guide: Is earnings-analysis the Right Skill for a Request?**

The earnings-analysis skill belongs to the earnings-reviewer agent plugin in Anthropic's anthropics/financial-services repository on GitHub. It produces equity research earnings update reports on quarterly results, in the institutional format that it associates with JPMorgan, Goldman Sachs and Morgan Stanley. Three questions settle whether it fits a request.

**1. Is the company already covered?** The skill is written for companies under existing coverage. A company that is not yet covered needs an initiation first, so the skill should not be used for it.

**2. What did the user ask for?** The skill fits a request for an "earnings update", "quarterly update", "earnings analysis", "Q1/Q2/Q3/Q4 results" or a post-earnings report. Two kinds of request go elsewhere. An "initiation report" calls for a different skill. A "flash note" or "quick take" calls for a different format.

**3. Does the reader want new information or the full picture?** An earnings update is addressed to clients already familiar with the company, and it assumes that they have seen the initiation report. Its subject is what has changed: whether results beat or missed estimates, key metrics, updated estimates and the effect on the thesis. Background gets no extensive retelling. Tables are held to 1-3 summaries of key metrics, and a full P&L, cash flow statement or balance sheet is left out.

When the company is covered, the wording matches and the reader needs only what is new, the skill applies. Its deadline then applies too: the report is to be published within 24-48 hours of the earnings release, a turnaround of 1-2 days.